Leaf fields are the parts of an Access Transparency event that are serialized into its entry (leaf) in the transparency log, a beta feature of Anthropic's Compliance API. Successful verification proves that the leaf fields of an event you hold match, byte for byte, what Anthropic committed. Coverage depends on leaf versions: a served field that no leaf version includes, such as `workspace_uuid`, is outside the proof. A field added to events later becomes covered only once a leaf version includes it.